The chronology skill in Anthropic's claude-for-legal litigation-legal plugin rates each dated event by its significance to the case theory, using three tags. 🔴 Key marks an event that is part of the matter's pivot fact or a key fact for or against the client. 🟡 Relevant marks context, pattern evidence, or support for a secondary argument. ⚪ Background marks an event that is useful for completeness but is not going in the brief. The tagging is Step 5 of the skill's workflow.